An engineering manager wants his team to see only the skills they wrote in-house, so he switched off the ones that ship with Claude Code. Later, a teammate who is building a plugin types `/plugin-authoring` and finds it gone as well.

The switch he used got wider in Claude Code 2.1.359, released January 5, 2027. The `disableBundledSkills` setting and the `CLAUDE_CODE_DISABLE_BUNDLED_SKILLS` environment variable were both changed to also turn off skills that come in built-in plugins, and `/plugin-authoring` is one of those.

For the manager's original goal this helps, since either control now covers skills from built-in plugins along with the other bundled ones. For the teammate, it explains the missing command: she should check whether `disableBundledSkills` or `CLAUDE_CODE_DISABLE_BUNDLED_SKILLS` is in effect for her sessions, because either one turns that skill off.